**Why would a tool definition sitting in my `tools` array ever be left out of the thinking prefix check? I thought everything in there was compared.**

There's one exception, and it concerns deferred tools. The Claude API's prefix check covers `system`, `tools`, and messages on models with preserved thinking, such as Claude Opus 5.5 and Claude Mythos 5.2, failing a thinking block when the content before it changed. A tool marked `defer_loading: true` isn't in Claude's context until something refers to it, so an unreferenced one doesn't count for the check.

The exemption depends on that condition: it holds only while nothing has referred to the tool. Ordinary tool definitions are compared, and a change as small as one word of a description counts.